# Decision guide: which `SDKResultMessage` field to chart (TypeScript Agent SDK)

The final result message of the TypeScript Agent SDK, `SDKResultMessage`, offers several overlapping measurements. Choose by the question being asked.

**Do you need a value for failed runs too?** Use fields that success results and error results both always have: `duration_ms`, `duration_api_ms`, `num_turns`, `total_cost_usd`, `usage`, `modelUsage`, `permission_denials`, `is_error` and `stop_reason` (string or `null`), with `uuid` and `session_id` as keys. `total_cost_usd` is an estimate, not a billing statement.

**Are you accounting for tokens or cost?** Choose `modelUsage`. Keyed by model name, it totals each model call that went through the query pipeline during the `query()` call, which takes in subagents, compaction and Workflow agents as well as the main loop. Token-counting requests and some other helper calls outside the pipeline aren't counted. In streaming-input sessions the totals accumulate across turns, so read the latest result and don't sum them.

**Do you want the main agent loop alone?** That is what `usage` reports. Subagent and auxiliary model calls are missing from it, and in streaming-input sessions it describes a single turn.

**Are you measuring responsiveness?** These three millisecond fields exist only when `subtype` is `"success"`:

| Question | Field | Measured at |
|---|---|---|
| When did the response stream open? | `ttft_stream_ms` | First `message_start` event |
| When did content begin? | `first_content_frame_ms` | First `content_block_start` or `content_block_delta` event, thinking blocks included |
| When was the first message whole? | `ttft_ms` | Arrival of the first complete assistant message |

`first_content_frame_ms` requires Agent SDK v0.3.260 or later. To chart how long the first message took to stream, subtract `ttft_stream_ms` from the larger `ttft_ms`.